**Knowing when another participant's video starts or stops (Zoom Video SDK for Web)**

When a peer turns video on or off, a Zoom Video SDK for Web app receives an `action` of `'Start'` or `'Stop'` together with a `userId`, delivered by `peer-video-state-change`. New dimensions arrive as `{width, height, type}` on `video-dimension-change`. A `VideoCapturingState` comes on `video-capturing-change`, and a `VideoActiveState` plus `userId` on `video-active-change`. The web reference in the partner-built Zoom plugin files these four as its video events.

```typescript
const client = ZoomVideo.createClient();
client.on('peer-video-state-change', ({ action, userId }) => {
  if (action === 'Start') { /* peer video on */ }
});
```